The initiating-coverage skill in Anthropic's anthropics/financial-services repository uses a quality checklist that defines what the investment thesis of an initiation report must contain. The thesis rests on 3-5 clear pillars. Each pillar is backed by specific data and quantification, and the financial impact of each one is quantified. The checklist also requires that catalysts be identified along with their timelines.